Checking model-written code against data, without having read it, was the goal Ramp's Chief Technology Officer set when he got a new model. Rahul Sengottuvelu wanted a large body of such code in a non-product place, so he used Ramp's testing suite in CI (continuous integration), where plenty of data could show whether it behaved properly. After a few weeks running in shadow, he reported, it had consistently outpaced the implementation Ramp already had. As he told Boris Cherny on Office Hours, the model that wrote it was Fable.